**Q: How does the Zoom plugin's Windows example shut off a screen share capture?**

It uses a short function named `stopShareCapture()`. In this Zoom Meeting SDK example, part of the partner-built Zoom plugin in Anthropic's knowledge-work-plugins repository, the function first calls `unSubscribe()` on the `IZoomSDKRenderer` that was subscribed to the share. Next it calls `disableFileOutput()` on the share renderer delegate, which closes the output file if one is open. Each pointer is checked for null before use. `g_shareRenderer` is the renderer, and `g_shareDelegate` is the `ZoomSDKShareRendererDelegate`.

```cpp
void stopShareCapture() {
    if (g_shareRenderer) {
        g_shareRenderer->unSubscribe();
        std::cout << "Unsubscribed from share" << std::endl;
    }

    if (g_shareDelegate) {
        g_shareDelegate->disableFileOutput();
    }
}
```